**Freeing an mcpdo connection in the middle of a load test**

To get an mcpdo connection back right away while an MCP Inspector load test is occupying it, interrupt the run. Outstanding calls are cancelled, new ones are not started, and the connection is free at once. The price is the report: with the calling process gone, there is no latency or error-rate summary for the partial run. The interrupt is Ctrl+C in the terminal running `mcpdo tools/call --load`.